EFS Transcripts give the team of a bucket-holding customer readable copies of prompts and responses. Enterprise Frontier Safeguards (EFS) delivers them selectively: the customer's bucket receives Transcripts only for requests that lead to a Safety Case, an item the customer's team reviews. A Claude request that the platform sends for the customer and that leads to no Safety Case produces no Transcript in that bucket.